On his first day with a new team's account, a web developer selects the model he used at his last job. He sends a prompt and gets an answer, but Claude Code also prints a line of this form:

`Switched to <fallback> because <model> is not available`

The message means that the model he chose isn't available to his account, and Claude Code retried the request on another model, the one named after "Switched to". He didn't need to configure backup models for this, because Claude Code can switch without a fallback model chain when the Anthropic API, Amazon Bedrock, Google Cloud's Agent Platform, or Microsoft Foundry refuses the model.

To address the cause, he runs `/model` in the session and picks a model that his account can use. Running `/status` shows which model he is on.